**Porting notes: moving Anthropic's example ticket classifier between SDK languages**

A team that prototypes ticket routing with the Claude API in Python and ships it in another language needs to know what changes and what stays fixed.

**The variable name changes.** In Python, the function `classify_support_request(ticket_contents)` builds the prompt as an f-string and places the ticket here:

```python
classification_prompt = f"""...
<request>{ticket_contents}</request>
..."""
```

| Language | Variable inserted into `<request>` tags |
|---|---|
| Python | `ticket_contents` |
| TypeScript, C#, Go, Java | `ticketContents` |
| PHP | `$ticketContents` |

**The output contract stays.** The prompt tells Claude to write a one-sentence summary in `<summary>` tags, to follow it with the classification label in `<intent>` tags, and to return only those two things. Keep both the order and the "return only" instruction.

**The examples stay.** The prompt includes sample requests paired with the summary and intent expected for each, a technique called few-shot prompting. They show Claude the format, which improves accuracy and consistency, so copy them over intact.

**The parsing approach stays.** Each part of the reply has its own XML tags, so a regular expression can pull out one part without the other. The Python version, applied to the reply text held in `summary_and_intent`, looks like this:

```python
import re

summary_match = re.search(
    r"<summary>(.*?)</summary>", summary_and_intent, re.DOTALL
)
summary = summary_match.group(1).strip() if summary_match else ""
```

Write an equivalent expression in the target language, and a second one for `<intent>`. The application can then use each value independently. The code that assigns tickets, for instance, can look at the intent alone.